**Q: When Claude calls `wait`, does the HTTP request just hang until my background task is done?**

No. The Claude beta Messages API does no waiting itself when the model calls the wait tool (`wait_20261101`), the tool it uses when it has nothing to do until a running tool call returns. The pause happens in your code. After you see the `wait` call, hold off and send your next request once one of these is true:

- A result from a running tool call is ready.
- The `timeout_seconds` in the `wait` call's input, if the model supplied one, has elapsed.
- Your own `max_wait_seconds`, set on the tool declaration, has elapsed.

So your agent loop needs its own timer and its own way of noticing finished work.